**What `stop_details` contains on the Claude API, and when it exists**

`stop_details` is the object that describes a refusal (`stop_reason: "refusal"`) in a Claude API response. Its `category` field serves program logic, which has to accept values it doesn't recognize. Its `explanation` field is text to display and should never be parsed. Under any other stop reason the object is `null`. Resumable Messages changes that: with the feature turned on, all responses include `stop_details`, and its `type` repeats the value of `stop_reason`.